**Where do I see whether I have API credit, and how do I top up?**

*I've been clicking around the Claude Console for a while and I'm not sure whether I've got any balance for API calls. Is it on the page with the keys, or somewhere else?*

Go to the Billing page of the Claude Console. That page is where you check your credit for the Anthropic API, and it is also where you add credit if you have none. The API keys page is for creating keys.

It's worth looking at Billing before you send requests, since they fail until credit has been added. A paid Claude plan doesn't settle the question, because API use is billed separately from the plan.